**Shared links via the Claude Dropbox plugin: only new ones, or existing ones too? Any confirmation step?**

Both kinds are covered, and there is a confirmation step. The Dropbox plugin for Claude can inspect Dropbox shared links, create them, or reuse them, and its listing in the Claude plugin marketplace attaches a condition to the feature: "Inspect, create, or reuse Dropbox shared links after confirmation." Creating a new link is thus one of three options, alongside examining a link and reusing one that exists. You ask in plain language, and the listing's example request for this feature is "Create a shared link for the Launch folder."